When a wilderness first aid study app gets a declined answer, it shows a "try again" button that resends the question to a second model from the phone. The developer would prefer one call and one answer.

Server-side fallback does this on Claude Platform. The request carries a `fallbacks` field, the API retries a refused request on another model, and a single response comes back. It is in beta on the Claude API and on Claude Models on Google Cloud (Anthropic managed), enabled with `server-side-fallback-2026-07-01`. The field takes `"default"` or a list of up to three entries.

Only a refusal from a safety classifier triggers the fallback; rate limit and overload errors don't. Batch requests can't use the feature, and neither can requests on Microsoft Foundry. Both return a 400 `invalid_request_error` if `fallbacks` is set.